**How Prototyping Took Hold at Spotify: A Sequence**

This order of events follows the account that Niklas Gustavsson, Spotify's Chief Architect and VP of Engineering, gave to Boris Cherny, creator of Claude Code, in Anthropic's Office Hours interview series. The times are relative to that conversation.

**Before AI coding tools.** Someone at Spotify who wanted to see an idea running had to motivate a group of engineers to build it. Even engineers could be stuck if they were not familiar with building in Spotify's mobile apps.

**The tools arrive.** According to Gustavsson, Claude and similar tools made it possible for anyone to describe an idea in natural language and have Claude implement it.

**Employees experiment.** As people worked this out, including staff who were not engineers, they began trying it in Spotify's real apps. Gustavsson called those apps "pretty complex beasts of code," but the experimenters started to see signs that they could do it.

**A few months before the interview.** Spotify began building infrastructure to make the process simple. Gustavsson described prototyping as an area of big investment, aimed at engineers and at non-engineers alike.

**At the time of the interview.** Spotify had a very simple way to get started on an end-to-end prototype, one spanning its mobile apps and its backend. It also ran an internal app store for prototypes, where employees could publish their own and look at or try out what colleagues had made. Gustavsson said a person could have a working prototype within an hour or two and start sharing it, showing what the idea looks like with real users and real data. He added that this had helped engineers who were less familiar with the mobile apps as well. In his words, such things "were unimaginable a year ago, and now we're doing them every day."